**With the Agent SDK moving to MCP SDK v2, do I need to rewrite all my `createSdkMcpServer` and `tool()` calls?**

Those calls can stay as they are. In the Claude Agent SDK for TypeScript, `createSdkMcpServer({ name, tools })` and `tool()` keep their arguments through the move.

The part to review is `createSdkMcpServer().instance`. Release 0.3.340 deprecated the MCP SDK v1 server held there. The release that switches the peer dependency to MCP SDK v2 (`@modelcontextprotocol/server` `^2.3.0`, in a 0.3.x release 7 days or more after 0.3.340) makes `instance` a v2 server with a new type. Search your code for uses of `.instance`, including type annotations written against the v1 server, since those are what the new type affects.